Zero data retention (ZDR), HIPAA-ready configuration and customer-managed encryption keys (CMEK) are three setups that keep an organization from adding Claude to its video calls during the beta period. Anthropic lists them among the cases where the feature is unavailable. The restriction applies for as long as Claude Meetings, announced on November 12, 2026, is in beta.